**Is there a special pricing scheme for tool use on the Claude API? My token counts went up once I added tools.**

As described in the evaluation answers of the Claude Cookbook guide "Retrieval augmented generation" (July 2, 2024), tool use requests are priced like regular requests: on total input and output tokens. Your counts rose because tool use adds tokens from four places:

- the tools parameter
- tool use content blocks
- tool result content blocks
- a special system prompt

Those additional tokens are counted the same way as any others, so a request with tools costs more because it carries more tokens.